**Connectors and the IP allowlist aren't part of the audit scope, right?** *I had `read:org_audit` filed as users, compliance, and plugins only.*

Both are included, on the read side. An Enterprise Admin API key with `read:org_audit` can call every Connectors API `GET` endpoint and the IP allowlist read endpoint. These two sets of endpoints are in beta.

They come in addition to the ones you remembered: the read endpoints of Admin API user management and the Compliance API, and the Plugins API `GET` endpoints. Since `read:org_audit` is read-only, changes need other scopes. Replacing the allowlist takes `write:ip_allowlist`, and approving or denying members' connector requests takes `write:connector_requests`.